**Is there a verbose flag to see why `ant` got refused?**

*First time with the `ant` CLI. A customer-owned storage command was refused and printed a wall of output. How do I find the reason?*

That output already contains what you need. When the Admin API refuses a request for Enterprise Frontier Safeguards (EFS, beta) customer-owned storage, the `ant` CLI prints the response body in full. Scan it for `error.details.error_code`: the `error_code` field inside `details`, inside `error`. Should you later move the script to an Anthropic SDK such as Python or Go, the same field is available by a different route. The SDK call fails with an error, and the text of that error holds the whole response body, including `error.details.error_code`.